An administrator who wants to grant access to Claude Platform on AWS without writing policy JSON can choose among five policies that AWS provides. All of them use `Resource: "*"` as their scope. Complete access comes from `AnthropicFullAccess`, and reading comes from `AnthropicReadOnlyAccess`. Running inference is the job of `AnthropicInferenceAccess`, while inference plus Claude Managed Agents actions calls for `AnthropicLimitedAccess`. A self-hosted sandbox worker uses the fifth, `AnthropicSelfHostedEnvironmentAccess`.